Gene expression comparison in Claude Science shows what differs between groups of samples. A user who has added Claude Science attaches either counts or test results to the chat and asks Claude which genes or pathways differ between the groups, for instance between untreated and dexamethasone-treated samples. Proteins can be compared by the same method. Selecting the result in Claude's answer on a computer opens it as an interactive viewer.